# Acceptance tests for a ZDR offboarding routine (Claude API, Python SDK)

A platform that offers zero data retention (ZDR) to its own customers, called end customers, records each eligible one with a mark: the `efs_edc_20261119` key in `policy_attestations` on that customer's user profile. The tests below describe how code that offboards a customer from ZDR should behave.

The call under test uses a beta method of the Python SDK:

```python
import anthropic

client = anthropic.Anthropic()

profile = client.beta.user_profiles.update(
    "uprof_011CZkZCu8hGbp5mYRQgUmz9",
    policy_attestations={"efs_edc_20261119": None},
    betas=["platform-efs-attestation-2026-11-05"],
)

print(profile.policy_attestations)
```

**Test 1: traffic stops first.** Given a marked customer, the routine stops sending that customer's requests with ZDR before it makes the update. A run that clears the mark while requests still go out with ZDR fails, because clearing the mark has no effect on how those requests are sent.

**Test 2: the payload is right.** The update sets `efs_edc_20261119` to Python's `None`, which is `null` in the API, and passes `platform-efs-attestation-2026-11-05`, the beta that was passed when the mark was set.

**Test 3: the response proves removal.** After a successful update, the printed `policy_attestations` doesn't contain `efs_edc_20261119`. The test looks for a missing key.

**Test 4: Enterprise Frontier Safeguards blocks the update.** Given a customer who also has Enterprise Frontier Safeguards through the platform, the routine stops their ZDR requests and never makes the update, so the mark remains on the profile. Stopping ZDR requests is what ends ZDR for a customer. The mark comes off only for customers who don't have Enterprise Frontier Safeguards through the platform.